Explaining a transaction requires knowing its chain, time, outcome, parties and contract, and TRES Finance returns each in a named field. The blockchain (ETHEREUM or SOLANA, for example) is in `platform`, the date in `timestamp`, the outcome in `success` and the hash in `identifier`. The top-level sender and receiver are `fromAddress` and `toAddress`. Any contract is named by `contract.contractName`, with the called function in `decodedFunctionName`. TRES's own label combines `classification.activity` and `.action`, and the token movements sit in `children[]`. These are the fields extracted by the Claude Code skill `tres-tx-story`.